**What does `"expires_at": null` mean on my Claude file? Did something fail during the upload?**

Nothing failed. In the Files API, `null` means the file was uploaded without the `expires_in_seconds` form field, so it has no expiration and persists until you remove it with `DELETE /v1/files/{file_id}`. Had you sent `expires_in_seconds`, `expires_at` would hold an RFC 3339 timestamp marking when the file expires. Seeing the field at all also tells you something about the request: `expires_at` is returned only when the `files-api-2025-04-14` beta header is absent. Requests that still send that header get file objects without it.